A safety officer wants assurance that a machine with a reported hazard cannot hide on a map full of efficiency percentages.

The floor schematic of the `daily-production-report` skill, in the Claude for Manufacturing plugin, follows the rule that safety leads. A machine with a safety-flagged diagnosis record is outlined in the critical colour and carries the words *"see safety block"*. The safety block itself stays the first thing under the report's title, above the schematic, so readers meet it before the map.

There is a separate case for incomplete records. If a record was blocked because its `safety_flagged` value is missing, that record does not colour its machine. The machine instead carries *"blocked, safety status unknown"*. The officer can therefore distinguish a machine with a flagged record from one whose record never stated whether safety was involved.